**Questions and Answers About the Meta Ads by Markifact Listing**

*What is it for?*
Meta Ads by Markifact is a Claude marketplace plugin for advertising on Facebook and Instagram, which together go by the name Meta Ads. It is offered as a way to create those ads, manage them and report on them in Claude.

*Who makes it, and how is it categorized?*
Markifact makes the plugin. Its two marketplace categories are Marketing and APIs.

*What developer tier does it have?*
The tier shown on its listing is Verified. The marketplace explains the term this way: "Verified plugins come from developers whose identity Anthropic has verified." The statement is about the identity of the developer behind the plugin.

*What comes with the plugin?*
Three items appear under the listing's "What's included" heading: Markifact, getting-started and meta-ads.

*Which address does it connect to?*
The included item named Markifact connects to api.markifact.com.

*How do the other two items differ?*
The getting-started component is for onboarding and for guidance on how the plugin's workflow runs. The meta-ads component is for working with Facebook and Instagram ads through Markifact.

*How is it added?*
The marketplace page has an "Add to Claude" link, which opens in a new tab.